`x-should-retry` takes priority over the HTTP status when the Anthropic PHP SDK considers repeating a failed Claude API request. If a response includes the header, its value of `true` or `false` settles whether another attempt is made. If the header is absent, the status decides. A second header, `retry-after`, governs the pause between attempts: the SDK waits as long as it says, and otherwise falls back on a short exponential backoff.